Always-on plus in process is the combination behind the self-hosted sandboxes quickstart for Claude Managed Agents (beta). One `ant` CLI worker polls the queue continuously and runs every session in a single process. The pairing answers the two questions that any worker deployment has to settle: how the worker claims work (always-on or webhook-triggered) and where each session runs (in process or in a sandbox per session).